A logistics company runs an overnight agent on Claude Fable 5.1 that reconciles freight invoices against shipping records. The engineer who built it wrote pages of step-by-step procedure, yet some mornings the job sits half finished because the model ended its turn early.

More procedure is aimed at the wrong problem. Claude Fable 5.1 can carry very long tasks with little direction about method, particularly when the goal is stated clearly. On complex asynchronous workloads, where nobody is waiting to reply, what helps is a prompt nudge against stopping before the work is complete. Anthropic's recommended system prompt wording includes this line:

```text
End your turn only when the task is complete or you are blocked on input only the user can provide.
```

The engineer can state the reconciliation goal clearly and add the system prompt instructions about finishing.